Under the shared responsibility model for Claude Enterprise MCP tunnels, the organization that runs a tunnel is responsible for all content and traffic that transits it. The organization also has a reporting duty: if it suspects a compromise, it notifies its Anthropic account team. Suspicion is the stated trigger for that notification.